**Replacing old turns when the history is append-only**

Earlier turns of a Claude message thread can't be swapped for a summary, because the server-held conversation only grows (Messages API beta, header `message-threads-2026-08-12`). To continue from a shorter history, an application writes the summary in its own code and opens a new thread whose create request holds that summary as a normal message, along with `system` and `tools`. The API's compaction on demand is no shortcut here: a threaded request gets a 400 for the `compaction` parameter, or for a `compaction` block sent with the `compact-2026-09-04` beta header.